Two jobs happen during a Claude Managed Agents session: running the agent loop and executing tools such as bash and file operations. The loop belongs to Anthropic's orchestration layer in either environment type. The container for the tools is the part you choose. Anthropic runs it if the environment has `config.type: "cloud"`, and you supply it on your own infrastructure if the environment has `config.type: "self_hosted"`. In the self-hosted case, each tool's inputs and outputs are still sent to Anthropic's control plane, and the web tools (`web_search`, `web_fetch`) never leave Anthropic's servers.